**Keep-tail compaction under preserved thinking**

Keep-tail compaction is a client-side scheme that summarizes a conversation's older turns and keeps the newest turns verbatim. On Claude API models with preserved thinking, such as Claude Fable 5.1 and Claude Haiku 5.5, each `thinking` block's `signature` records the system prompt, tools and messages that came before it. The kept turns fail this prefix check, because their thinking was produced while the full history was present and a summary now stands in its place. Without the `compact-2026-09-04` beta, keep-tail compaction has no append-only client-side form, meaning no version that leaves already-sent content unchanged.